Sam froze last week on what should have been an easy opening question in civil procedure and wants to know which basics to have ready. The cold-call-prep skill of the Law Student plugin in anthropics/claude-for-legal treats facts-level questions as the warm-up. They ask who the parties are, what happened, what the procedural posture is, what the trial court and the appellate court below did, and why the case is in the casebook, including what subject it illustrates.

Holding/rule questions form the next category. The first is "What's the holding? One sentence." The others ask for the rule that comes out of the case, which the skill calls the portable takeaway, and how the student would phrase that rule in an outline. Facts usually go first in class, then Holding.